A research institute runs Claude Desktop through its cloud provider and is adopting Claude Enterprise. Tomás, the administrator, hears two requests: the finance office wants a clean changeover, while some analysts want to keep using the old setup for a while.

The Claude Desktop migration to Claude Enterprise offers two options, and Tomás chooses one of them. He can move everyone to Claude Enterprise, or he can let each user switch between the cloud provider and Claude Enterprise at sign-in. The second option suits the analysts, because each person picks when signing in.

Two names are worth explaining to staff. The app running on the cloud provider is called Claude (third-party). After the move, Claude Desktop's own messages refer to it as `your other Claude setup`.